**Before and after: a gateway changes its key header in front of self-hosted Claude Managed Agents**

**Before.** A model gateway accepted the same requests as the Claude API, with one long-lived credential. The self-hosted Claude Managed Agents server therefore kept the default `anthropic` provider. `ANTHROPIC_BASE_URL` pointed at the gateway, and `ANTHROPIC_AUTH_TOKEN` held the credential (`ANTHROPIC_API_KEY` can hold it too). The operators had removed `ANTHROPIC_API_KEY` when they added the token, because the server would have sent that key in its place. It is kept in `.env` on Docker Compose, or in the `cma-server-upstream` Secret on Kubernetes, which `earlierNames: true` renames. Under this provider, the gateway could add no `cache_control` breakpoints.

**After.** The gateway now wants its credential in another header. That case calls for the `gateway` provider with the `anthropic-messages` format:

```yaml
inference:
  provider: gateway
  gateway:
    url: "https://llm-gateway.example.com/v1/messages"
    format: anthropic-messages
    model_map:
      claude-opus-5-6: "corp-claude-opus"
      claude-sonnet-5: "corp-claude-sonnet"
```

A `credentials` block beside `gateway` names the key's variable and its header.

**What changed**

* `url` is the complete address of the gateway's Messages route and contains no `{model}` placeholder. `model_map` supplies the IDs that the gateway expects.
* The gateway may now add one `cache_control` breakpoint. Any more can make some turns fail.
* Keeping a model's earlier thinking takes a server setting in this format: `inference.thinking_binding` set to `true`.

**What stayed the same.** The gateway still has to forward the entire `anthropic-beta` header and the `thinking.block_binding` field in Claude API requests, which let models retain earlier thinking. Configure that ahead of the server restart, and confirm it before enabling `thinking_binding`, or turns can fail.